Cluster-admin rights, or an equivalent level of access, are required to install self-hosted Claude Managed Agents on Kubernetes, because the install creates namespaces, Roles and a ClusterRoleBinding. Permissions are only part of the checklist. The cluster must be able to reach a PostgreSQL database at version 16 or later, and the machine you install from needs `helm`, `kubectl`, `docker buildx`, `openssl` and the `ant` CLI.